Before leaving for a two-hour lab session, a graduate student converts several scanned journal articles so that their text can be searched. She plans to fetch the results when she gets back and wonders whether they will still be waiting.

She used GetSearchablePDF, a Claude marketplace connector that adds a text layer to scanned PDFs and images. Its listing states: "Files and their searchable versions are deleted after 60 minutes and are never used for training." The deletion covers both what she uploaded and the searchable copies produced from it.

By that rule, two hours is too long. She should use the Download button shown for each file in the conversation's panel before she goes. The same sentence in the listing also tells her what else happens to the files: GetSearchablePDF says they are never used for training.